Marcus runs an MCP server for a repository host. One customer watches forty repositories through a single callback address, and he wonders whether each subscription needs its own "do you want this traffic?" check, and whether an attacker could use those checks to bombard someone.

The MCP Events extension (SEP-3415, created 2026-10-05, status Final) caches endpoint verification per `(principal, url)`, where the principal is the same MCP identity used to authorize tools. One successful challenge handshake, allowlist hit or match in the receiver's well-known document covers all of that principal's webhook subscriptions to that URL, across refreshes and across different `arguments`.

Marcus's customer is verified once, and changing `arguments` cannot multiply verification POSTs aimed at a victim. He must keep the principal in the cache key, though: a second principal subscribing to the same URL is not excused from the challenge by the first one's verification.